Three weeks after a colleague was removed from the company's Claude organization, Wen notices the colleague's name still listed as owner of a vulnerability-scanning project for a legacy billing service. The colleague's other projects changed hands. This one had its scanning put on hold beforehand.

This is expected behavior in Claude Security, the code vulnerability scanner in beta for Enterprise plans. Normally, a removed owner's project passes to someone with the Full role on it, or otherwise to the organization's Primary Owner or an Owner. A paused project is the exception and keeps its old owner.

Ownership moves in either of two ways: scanning resumes, or someone with the "Manage all projects" permission transfers the project. If the billing project should stay paused, Wen needs to ask a person with that permission to make the transfer.